The Sequence connector's Claude marketplace listing names 18 tools. Nine start with "get": `getBillingSchedule`, `getCreditNote`, `getCustomer`, `getInvoice`, `getInvoicedRevenue`, `getOutstandingInvoices`, `getProduct`, `getRevenueJournal` and `getRevenueWaterfall`. Eight start with "list": `listBillingSchedules`, `listCreditNotes`, `listCustomerAliases`, `listCustomers`, `listInvoices`, `listPrices`, `listProducts` and `listRevenueJournals`. The remaining tool is `whoami`. A note on the listing says that "more tools are coming soon."